**Q: New to this. Does each customer have to register our product in their own Anthropic account before Claude Platform OAuth recognizes it?**

The registration is on your side. Your product is identified to `auth.claude.com` by an OAuth app, which is registered in your Claude organization, your company's organization account with Anthropic. The OAuth app has a client ID, a name, a logo, a homepage, and redirect URIs.

Customers do have their own Claude organizations: each customer that links for billing has one. What joins their organization to your product is a connection, which ties it to one of your user profiles (records in your organization that stand for customers). Keep in mind that Claude Platform OAuth is a Beta Service and might not suit production use.